A developer wrote a slash command that embeds a shell line, and she runs Claude Code in auto mode. After updating, she wonders what now decides whether that embedded line may run. Claude Code 2.1.271 changed the answer. Inline `!` shell commands inside a skill or a slash command used to go to auto mode's classifier. From that release on, they follow default-mode permission rules instead.

Her permission rules are therefore the place to look when an inline command is allowed or blocked. The release also covers the gap where her rules say nothing: a command that no rule decides runs as a reviewed tool call. The change applies equally to skills and to slash commands.